# Worked example: tracing a URL image request from input to token count

This example follows one Python call to Claude's Messages API, using `claude-opus-5-6`. Claude accepts pictures and words in the same request, so a single user message can carry an illustration and a question about it.

**Step 1: build the message.** A text-only request can pass a string as `content`. With an image, `content` becomes a list of blocks, each labeled by its `type`. Here the image block comes first and the question follows it.

```python
import anthropic

message_from_url = anthropic.Anthropic().messages.create(
    model="claude-opus-5-6",
    max_tokens=1024,
    messages=[
        {
            "role": "user",
            "content": [
                {
                    "type": "image",
                    "source": {
                        "type": "url",
                        "url": "https://platform.claude.com/docs/images/vision-example.jpg",
                    },
                },
                {"type": "text", "text": "What is in the above image?"},
            ],
        }
    ],
)
print(message_from_url)
```

**Step 2: inspect the `source` object.** It tells the API where the image comes from. This one holds two keys, `type` and `url`. The `media_type` and `data` keys, which belong to the base64 form, are absent.

**Step 3: read the reply.** The result is an ordinary assistant message. In Anthropic's sample output for this image and question, `content` held one `text` block, in which `claude-opus-5-6` described a flat-design sunset with birds, mountains and water. The remaining fields of interest were:

| Field | Sample value |
| --- | --- |
| `role` | `assistant` |
| `stop_reason` | `end_turn` |
| `usage.input_tokens` | 1030 |
| `usage.output_tokens` | 350 |

The 1030 input tokens covered the picture and the short question together. These counts describe one sample exchange and are not fixed values for image requests.